**Q: I saw something called Launch Radar in Anthropic's claude-for-legal repo. What does it actually do?**

Launch Radar (`launch-radar`) is a Claude Managed Agent template in the GitHub repository anthropics/claude-for-legal. It runs a scheduled scan of a product team's launch tracker, which can be Jira, Linear or Asana, looking for launches that will likely need legal review in the next few weeks. Each launch is triaged against the product counsel's risk calibration, the team's own record of which kinds of launches usually block, require work or are merely FYI. The output is a weekly radar memo that covers three things: what's coming, what needs legal attention, and what triggered a flag.